The head of people at a design software startup cares about the human side of the company's agentic coding rollout: whether engineers enjoy their work, how soon newcomers contribute, and whether product teams still queue for an engineer's help.

Anthropic's guide "How to scale agentic coding across your engineering organization" gives a measure for each concern. Developer satisfaction comes from surveying engineers about time spent on repetitive versus creative work, and it matters for retention and productivity. Onboarding duration is how quickly new hires reach meaningful productivity; shorter ramps reduce training costs and improve team capacity sooner. Cross-functional efficiency tracks how often other teams need dedicated engineering support for prototyping and testing, where reduced dependencies can indicate broader technical capability.

In practice he would run a survey, time new hires' ramp-up, and count the prototyping and testing requests that reach engineering from other teams.